At a curriculum meeting, a faculty member objects that software which helps students with cases might remove the very thinking they enrolled to practice.

A colleague reads out the design principle of Claude for Law School Clinics, a plugin from Anthropic's anthropics/claude-for-legal repository: "It accelerates the non-educational parts. It preserves the analytical work."

The plugin's README explains the intent. It says the plugin cuts the time cost of everything around the lawyering, so that the same students and professor serve meaningfully more clients, and students spend more time on the analysis and strategy that make clinical education worthwhile. The commands show where the line falls. `/memo` scaffolds a case analysis without writing it, `/draft` produces a first draft and not final work product, and `/deadlines` leaves the date math to the student.